# Design note: "open in Claude" links on a team wiki

**Goal.** Our on-call page should give engineers an entry point to Claude on whichever surface they are using.

**One link per product.** No single link covers every surface. Claude Code uses `claude-cli://` deep links, which open a terminal session locally on the computer where the link was clicked. Claude Desktop handles a different scheme, its own `claude://` links, and shareable links can open a Desktop session on a remote machine over SSH. For phones, a link can open the new-session page in the Claude app on iOS or Android. The page will list these three entry points separately, each labeled with the product that it opens.

**Constraint: the renderer.** The platform that displays a Claude Code deep link must allow custom URL schemes. Some Markdown renderers accept only `http` and `https` and strip the rest. GitHub is one of them, in READMEs, issues, pull requests, and wikis. There, this Markdown:

```markdown
[label](claude-cli://...)
```

renders as the bare word `label`. The link is gone and the URL is removed, so a reader has nothing to click or copy.

**Decision.** Because our wiki is on GitHub, each `claude-cli://` URL goes in a code block, where it stays visible, with an instruction to paste it into the browser's address bar:

```text
claude-cli://open?repo=acme/payments&q=review%20open%20PRs
```

If the page moves to a platform that allows custom URL schemes, the Claude Code entry can become an ordinary clickable Markdown link.